The Shutterstock plugin in the Claude Marketplace lists exactly one tool, named `search`. No other tool appears under the Tools heading of its listing. The same listing describes the plugin as a way to search and download premium images, videos, music and sound effects, and it offers an "Add to Claude" link.